The `-output json` flag makes `spire-agent api fetch jwt` print a two-element JSON array: the SVID response and the bundle response. When verifying SPIFFE Workload Identity Federation for the Claude API, `jq` pulls the bare JWT-SVID (the workload's signed identity token) from the first element. SPIRE versions lacking `-output` print a labeled block, and `awk` extracts the token line from it.

```bash
# SPIRE with the -output flag
spire-agent api fetch jwt \
  -audience https://api.anthropic.com \
  -socketPath /run/spire/sockets/agent.sock \
  -output json \
 | jq -r '.[0].svids[0].svid'

# SPIRE without the -output flag
spire-agent api fetch jwt \
  -audience https://api.anthropic.com \
  -socketPath /run/spire/sockets/agent.sock \
 | awk '/^[[:space:]]*eyJ/{print $1; exit}'
```